**Asking Claude for Pinecone index tasks in ordinary words**

"Create a new index for my embeddings model" and "list my Pinecone indexes" are requests that a user can put straight to Claude in Claude Code, as an alternative to typing a slash command. Plain-language requests of this kind are one of the ways to use the Pinecone plugin for Claude Code, which integrates the Pinecone vector database and also offers slash commands like `/pinecone:quickstart`.